Setting up @Claude for a new marketing channel, an operations coordinator is about to paste in the company-wide writing conventions, just to be sure they apply, followed by notes on the channel's campaigns.

The config-guide skill of the claude-tag-troubleshoot plugin (in Anthropic's claude-tag-plugins repository) advises against the pasting. Both texts are custom instructions, the free text appended to Claude's system prompt, and the skill recommends keeping them scoped to where they belong: the org level for universal conventions and the channel level for channel-specific context. Its warning is "Don't duplicate", because a channel automatically inherits the org's text, and repeating it just bloats the prompt. The coordinator should leave the writing conventions on the org-level agent and put only the campaign notes on the channel agent scope. At runtime the two are concatenated, with the org's text placed ahead of the channel's.